An MCP server that used to answer at `https://mcp.example.com/sse` may later be listed at `https://mcp.example.com/mcp`. When that happens to a connector in the Connectors Directory, the catalog of MCP servers used across Claude products, the provider has changed the endpoint URL behind its listing. Providers do this from time to time as a routine matter of their own. The event is called an endpoint change, and Claude users may notice its effects on connectors they added earlier.